`/screen`, a slash command in the equity-research plugin of Anthropic's anthropics/financial-services repository, takes screen criteria as its argument. The command file shows the expected input in its argument hint:

```
argument-hint: "[screen criteria, e.g. 'undervalued midcap tech']"
```

When criteria are provided, the command tells Claude to use them. When none are given, Claude is to ask the user what they are looking for: long/short, sector, style or theme.